An online auction house is shutting down its old lot-description assistant at noon, yet three cataloguers are halfway through long jobs with it. The developer's plan is to wait until all three finish and only then retire the assistant, which means watching a dashboard all afternoon.

With Claude Managed Agents the wait is unnecessary for the sake of those jobs. Archiving an agent through `POST /v1/agents/{id}/archive` makes the agent itself read-only, while sessions (the stateful interactions already started from it) continue to run. The cataloguers can finish their lots.

Two consequences need planning before noon. New sessions cannot reference the archived agent, so any "start new job" button that uses its ID must point to another agent first. The archive also cannot be reversed, since no unarchive exists, so the team should be certain the old assistant is finished permanently.